**What a non-lawyer takes to an attorney before a launch**

A non-lawyer who answers no when asked about attorney review is given something to carry to a lawyer: a 1-page summary. Five things go on it, namely the launch itself, findings by category, open questions, the risk that remains after conditions, and three things to ask before the launch goes out. Producing this brief is what Claude is instructed to do at the clearance gate of launch-review, a skill in the product-legal plugin of Anthropic's claude-for-legal repository.